**Display name** is the first value you enter when registering an AWS KMS key as a customer-managed encryption key (CMEK) in the Claude Console on Claude Platform. Click **Add key** under **Encryption keys**, type the name, select **AWS KMS**, and click **Continue**. Next, paste the key ARN and click **Add**. The key is tested in a separate step: find it in the **Encryption keys** list and click **Verify** next to it.